A network engineer named Sipho wants to compare his company's firewall records against the addresses permitted for its Claude organization. His parser was written for IPv4 only, and it assumes entries arrive in numeric order.

Both assumptions need revisiting. The `ip_ranges` field returned by the Get IP Allowlist endpoint, `GET /v1/organizations/ip_allowlist`, is an array of strings, each an allowed range in CIDR notation (an address followed by a prefix length). The strings are sorted by their text. The example response holds an IPv4 range and an IPv6 range side by side:

```json
"ip_ranges": [
  "192.0.2.0/24",
  "2001:db8::/48"
]
```

Sipho's parser should accept both forms and apply its own ordering if it needs a numeric one. The endpoint is in beta, requires `anthropic-beta: admin-ip-allowlist-2026-10-22`, and serves Claude Enterprise and Claude Console organizations.